The Claude Model Catalog lists 18 current recommended models in five families, and every one has Active status. Claude Fable comes in versions 5.2, 5.1 and 5, and Claude Mythos has the same three version numbers. Claude Opus is the largest family, with 5.6, 5.5, 5, 4.8, 4.7 and 4.6. Claude Sonnet offers 5.6, 5.5, 5 and 4.6, while Claude Haiku offers 5.5 and 4.5. The Mythos models are Active for verified organizations only.